Four kinds of failure appear in the logs of a screenwriting tool that set `fallbacks` so another model would answer declined requests. The developer expected the second model to cover all four, but it stepped in for only one.

On the Claude API, fallback is triggered only when a safety classifier declines, which returns 200 with `stop_reason: "refusal"`. Even then, server-side fallback doesn't retry a refusal in an excluded category.

The other three kinds trigger no fallback:

- Claude declines in its own words, which is a 200 response with ordinary text.
- Input or copyright validation rejects the request, which is a 400 error.
- A rate limit, overload, or server error occurs, which is a 429, 529, or 500 error.

The screenwriting tool needs its own handling for those three cases and for refusals in excluded categories.